**Q: I've got a Zoom Phone call log entry for one of our users, and I want the voicemail that goes with it. Is there a way to get there from the call log?**

There is. The Zoom Phone API has an operation that gets a user's voicemail details from a call log:

```
GET https://api.zoom.us/v2/phone/users/{userId}/call_logs/{id}/voice_mail
```

Its operation ID is `getVoicemailDetailsByCallIdOrCallLogId`, and the Zoom plugin's rest-api reference in anthropics/knowledge-work-plugins files it under the Voicemails tag. The path takes two parameters, `{userId}` and `{id}`. Watch the last segment: here it is the singular `voice_mail`, whereas the other voicemail paths, such as `/phone/voice_mails/{voicemailId}`, use the plural `voice_mails`.